Partway through a long read of Claude budget data, a watchlist tool at a seed supplier notices a newly flagged employee and adds her to the query. The next call fails with a 400: "cursor does not match current query parameters". In the Spend Limits API for Claude Enterprise, a pagination cursor (the `next_page` token sent back as `page`) is bound to the filters that issued it. Changing `user_ids[]`, `period[]`, `status[]` or `actor_ids[]` and then passing an old cursor produces that error. The tool should drop the cursor and begin a new sequence from the first page with the longer list. Such list filters use bracket notation, with the name and `[]` repeated once for each value:

```text
user_ids[]=user_01AbCdEfGh&user_ids[]=user_01JkLmNoPq
```